**Q: Claude usually batches its tool calls for me, but sometimes it doesn't. Can I make it more consistent?**

Yes. Claude's latest models already have a high success rate at parallel tool calling with no prompting, and a prompt can push that to about 100 percent. A good one covers three rules: issue all independent calls in parallel, go sequentially when one call's parameters depend on an earlier call, and never fill in placeholders or guessed parameters. Here is a shortened version:

```text
<use_parallel_tool_calls>
If you intend to call multiple tools and there are no dependencies between the tool
calls, make all of the independent tool calls in parallel. However, if some tool calls
depend on previous calls to inform dependent values like the parameters, do NOT call
these tools in parallel and instead call them sequentially. Never use placeholders or
guess missing parameters in tool calls.
</use_parallel_tool_calls>
```